**Why a project coordinator shouldn't get group editing**

Lena coordinates projects at an architecture firm and keeps asking the Owner to create Claude groups for new teams. The Owner considers letting her do it herself.

On a Claude Enterprise plan, creating and editing groups comes with the Identity & Access admin permission at "Can manage," and that level reaches much further. A custom role with it can create and edit groups and roles, including its own role definition. It can also turn on Owner access (beta), the permission that gives a custom role all the admin permissions of an Owner. Members holding it can therefore expand their own access, and there's no way to grant only the group-editing part of the area.

The permission should be reserved for trusted security and IT administrators. The Owner routes Lena's group requests to the firm's IT administrator.